# How to type a geometry estimate by hand

The geometry estimate contract in the claude-for-manufacturing plugin (anthropics/claude-plugins-official on GitHub) must be hand-authorable. Where the Fusion CAD tool is not connected, an estimator types the part into the contract's shape from the drawing. These steps cover the integrity, stock, datum and feature entries.

1. **Record integrity.** A `hand_entered` estimate opens no CAD document, so set `document_integrity.result` to `not_applicable`. The other values are `clean`, `foreign_geometry` and `not_checked`. Because the result is not `clean`, fill in `detail`.
2. **Enter the stock.** Give `material` as the drawing states it, plus `source_ref`; both are required. Add `form` (bar, plate, round, casting), `size` with units, and `fit_check` where possible, since these three may be null.
3. **List the datums.** Each needs a `label` (A, B, C), `feature`, `basis` and `source_ref`. Use `stated` as the basis when the drawing identifies the datum feature. Use `inferred` when the drawing references the datum without identifying its feature and you assigned it from the dimension scheme. Every inferred datum is shown at Gate 3, where the estimator rules on the estimate.
4. **Write the features.** Use one row per feature or patterned feature set, with `type` (face, pocket, through-bore, hole pattern, fillet, chamfer, slot, thread), `count`, `dimension` with units as read, `tolerance_driver`, `reading_basis` and `source_ref`. Cite the view and zone or the note number, because a feature without `source_ref` is not permitted.
5. **State how each tolerance was read.** Set `reading_basis` to `printed_callout`, `general_note`, `from_text` or `unreadable_flagged`, the vocabulary that the plugin's intake form also uses. Applying a general-note tolerance to a feature counts as reading and cites the note; anything else is not a tolerance at all.